Fifty agents can work on a single problem at League with no one watching them, says Jordan Christensen, the company's SVP of Data and AI Engineering. The safeguard comes afterward: an engineer must review and sign off before any of the work ships. Every agent handles its own portion of the build, from writing code and running tests to opening a pull request. League coordinates them through an orchestration layer it built on Claude Code, named Swarm.